**Returning `{ deny }` from a `tool.call` hook**

`{ deny: '...' }` is the result a Claude Code mod's `tool.call` hook returns to refuse a tool call. When the hook returns it without calling `next`, the handler that would otherwise lead to the permission check and the tool, the command never runs and the user sees no permission prompt. The text in `deny` goes to Claude, so it works best as an instruction Claude can act on.

```javascript
on('tool.call', { tool: 'Bash' }, async () => {
  return { deny: 'Bash is turned off in this project. Use the file tools.' }
})
```